An engineering director is deciding whether to let coding agents act with fewer approval prompts. She has seen demos and now wants accounts from companies that ship real software this way.

Anthropic's article "Running auto mode in production", written by Molly Vorwerck and dated August 7, 2026, gives her three. It covers auto mode in Claude Code, a setting in which a classifier evaluates each action an agent wants to take and blocks the ones that look potentially harmful. To see how the setting holds up in production, Anthropic spoke with teams at Nuro (autonomous driving), Gusto (SMB technology) and Garner Health (healthcare technology). The article describes how and why those teams use auto mode as their daily driver to balance speed with safety in their production environments. It is listed as a 10-minute read.